On the whiteboard of a podcast-editing company are five AWS account names and a plan to switch them all over on Friday, so that studio clients' requests on Amazon Bedrock are no longer stored. One of the five runs Claude Fable.

The feature is zero data retention (ZDR) for end customers, meaning the company's own customers, and only some companies can offer it. On Amazon Bedrock the work begins with a message to the Anthropic account team that covers four points:

- which AWS accounts the company plans to use
- which of those accounts serve Claude Fable
- whether the company can offer ZDR
- whether terms it accepted earlier cover this

The Friday plan has to change for the Claude Fable account. An account that serves Claude Fable must not be opted in until the account team has answered.